**My client just said yes to a proposal. Does the Automations.app proposal plugin for Claude stop at the pitch, or can it help with the paperwork that follows?**

It goes beyond the pitch. Automations.app's Proposal & eSign Proposals plugin in the Claude marketplace includes a component called `contracts-and-client-documents`. According to the listing, it turns confirmed proposal terms into drafts for contracts, client documents, renewals, handoffs or changes. Two words in that description matter. The starting point is *confirmed* terms, which fits your situation now that the client has agreed, and the output is *drafts*. Because renewals, handoffs and changes are on the list too, the component covers documents from later in a client engagement as well as the first contract.